**Four warning signs in Claude eval output**

The four warning signs are patterns in the results of a Claude app eval that are almost never genuine measurements:

- `cost_usd` reads `$0.00`.
- `latency_s` reads `0.0`.
- `usage` is empty.
- A metric holds one flat, constant value across all cases.

Any one of them points toward a defect in the runner, the script that executes the app on each input and records the metrics. Output containing such a value should be held back rather than shown as a finding about the application.